**Minimal Python example for citations on a string of text**

*New to the Claude API. I have some text in a Python string and want answers that cite it. What does the request look like?*

Send the text as a `document` block in the user message, next to a `text` block holding your question, and set `"citations": {"enabled": True}` on the document. With the Anthropic Python SDK and the Messages API:

```python
import anthropic

client = anthropic.Anthropic()

response = client.messages.create(
    model="claude-opus-5-6",
    max_tokens=1024,
    messages=[
        {
            "role": "user",
            "content": [
                {
                    "type": "document",
                    "source": {
                        "type": "text",
                        "media_type": "text/plain",
                        "data": "The grass is green. The sky is blue.",
                    },
                    "title": "My Document",
                    "context": "This is a trustworthy document.",
                    "citations": {"enabled": True},
                },
                {"type": "text", "text": "What color is the grass and sky?"},
            ],
        }
    ],
)
print(response)
```

Your string goes in `source.data`. The `title` and `context` fields are optional: the model receives them, but they aren't used as cited content.